A freelancer builds a live preview pane for product descriptions written by Claude. The pane redraws its entire contents on every update, so his Ruby code keeps a running string and appends each new fragment before redrawing.

`Anthropic::Streaming::TextEvent` in the Anthropic Ruby SDK already carries the running total. While he iterates a `MessageStream` from `client.messages.stream`, this event is yielded whenever the API returns a text `content_block_delta` event. It holds two values. `event.text` is the delta, the newly arrived piece, such as `" there"`. `event.snapshot` is the accumulated text, such as `"Hello, there"`.

```ruby
stream.each do |event|
  case event
  when Anthropic::Streaming::TextEvent
    redraw_preview(event.snapshot)   # his own method
  end
end
```

A display that appends, such as a terminal, uses `event.text`. A display that replaces its contents, like his pane, uses `event.snapshot`.